Before a library's reading-recommendation bot can deploy itself, somebody has to create its workspace, service account, federation issuer, and federation rule. The IT lead is an organization admin, but her everyday sign-in is a workspace login.

For this one-off job with the Anthropic Terraform provider on the Claude API, she signs in at a terminal with organization-level scope:

```bash
ant auth login --profile admin --scope org:admin
```

The command makes `admin` the active profile, so a default provider block picks it up when she applies the configuration. A variable such as `ANTHROPIC_API_KEY` would win over the login and needs unsetting first.

The `admin` profile remains the active one after the apply finishes. To return to her usual profile, she runs:

```bash
ant profile activate default
```